# How to respond to `external_key.failed` or `external_key.recovered`

These two events come from organization webhooks, a beta feature of the Claude API. They tell you that your key management service (KMS) keeps refusing a customer-managed encryption key (CMEK), or that the key works again. The procedure is the same for both.

**1. Acknowledge the delivery.** Return `2xx` first.

**2. Validate the key.** Take the key ID from `data.id` and authenticate with an Admin API key or an `org:admin` token:

```http
POST /v1/organizations/external_keys/{external_key_id}/validate
```

**3. Read `status`.**

- For `failure` with an `error` message that says to try again, follow the message and validate once more.
- For `failure` with any other message, move to CMEK troubleshooting to find the fix.
- For `success`, continue to step 4. Validation exercises one workspace at most, and the KMS might still refuse others, as happens with an AWS key policy that lists workspaces.

**4. Test each workspace.** List your workspaces with `include_default=true`, keep those whose `external_key_id` holds the key's ID, and send one Messages API request in each, using an API key that can act in that workspace.

**5. Interpret each result.**

| Result | Meaning for that workspace |
| --- | --- |
| `cmek_key_disabled` or `cmek_key_network_blocked` | Your KMS refuses Anthropic. |
| `cmek_key_unreachable` | Anthropic can't reach your KMS. |
| Success | The key works, or it stopped working under an hour ago. |

**6. Allow for lag in both directions.** Requests can keep succeeding for up to 1 hour after a key stops working, so resend any successful request an hour after `external_key.failed`. After a fix, an error can persist for a few minutes.